Every evening Viktor refreshes GitHub to see whether the tests passed on Claude's change, ready to copy any failure log back into the chat. He also remembers leaving automatic fixing off for his other cloud sessions.

In Claude Code's Projects (public beta on Pro, Max, Ultra, Team, and Enterprise plans), he can stop checking. Tasks run in threads, and unless told otherwise, a cloud thread watches its pull request after it opens, with auto-fix turned on. This holds whether or not auto-fix is on for Viktor's other cloud sessions. The thread pushes fixes when CI fails and addresses review comments. When checks pass and the pull request is ready for him, it replies in the thread. Viktor should therefore expect new commits on the pull request after a CI failure without asking for them.